# Publishing a plugin in Anthropic's directory

Anthropic's directory is the public listing where people find plugins for Claude. A developer gets a plugin listed by submitting it from a GitHub repository through the developer portal at claude.ai/directory/manage. Anthropic checks every version before it can go live. After that, people add the plugin from claude.ai and use it in chat, Cowork, and Claude Code.

Three things are needed for a submission. The developer needs a plan and role that can submit to the directory. The plugin has to be in a repository on github.com, because that is where the directory reads plugins from. The developer's GitHub account also has to be connected on claude.ai. The portal checks that the connected account can push to the repository, so the account should be connected before anything else.

All listed plugins must comply with two documents, the Anthropic Software Directory Terms and the Anthropic Software Directory Policy. The submission also has a **Compliance** step. On that step, the developer checks that the contact email is an address where Anthropic can reach them about the submission, and selects all four acknowledgements.

Some plugins reference a remote MCP (Model Context Protocol) server that the developer built or runs. Such a plugin needs two submissions. When the portal asks **What would you like to submit?**, it offers **Plugin bundle** and **MCP connector**. The plugin goes in as a **Plugin bundle**. The server goes in separately as an **MCP connector**, an option that lists one remote MCP server as its own connector, unless that server has already been submitted.